**Where to override tab handling and navigation**

Opening, listing, switching and closing tabs each have their own override slot in the Claude API browser tool family, and so does navigation. The slots are named `new_tab`, `list_tabs`, `switch_tab`, `close_tab` and `navigate`. A request to the beta Messages endpoint (POST `/v1/messages`) places them inside `configs` on the entry whose type is `browser_toolset_20260801`. Since that object is sparse, someone adjusting only `close_tab` supplies just that key, and the other four members continue with their defaults.